The scope of the "Model deprecations" page is every Claude model. For each one it reports lifecycle status and the retirement commitment. Claude Opus 4.8 illustrates the two kinds of information: its status is Active (legacy), and its retirement will come no sooner than May 28, 2027. The page is part of the Claude Platform documentation, at https://platform.claude.com/docs/en/about-claude/model-deprecations.